**Q: Which Amazon Q in Connect features apply to both agents and end-customers?**

Anthropic's case study lists three shared capabilities in Amazon Q in Connect, the Claude-powered customer service assistant from Amazon Connect. The first is real-time response analysis, which automatically identifies customer intent. The second is multi-turn disambiguation, which clarifies complex needs through dialogue, over several exchanges. The third is customizable prompt templates, which let a business adapt the assistant to its unique voice, policies and workflows. These sit alongside features specific to each group, such as recommended actions for customer service agents and instant conversational self-service for end-customers.